**Q: Is there a `-latest` style alias or a dated snapshot for Claude Sonnet 5.6, or just the one name?**

Just the one name. On the Claude API, Claude Sonnet 5.6 is `claude-sonnet-5-6`, and that ID is fixed. It carries no date suffix, and no separate alias exists alongside it. A Messages API call in Python passes it as `model`:

```python
client = anthropic.Anthropic()

response = client.messages.create(
    model="claude-sonnet-5-6",
    max_tokens=4096,
    messages=[{"role": "user", "content": "Name three uses for a message queue"}],
)
```

Older code may hold a dated ID such as `claude-sonnet-4-20250514` for Claude Sonnet 4. Claude Sonnet 5.6 has no equivalent form, so a config file that keeps one field for an alias and another for a dated version needs only `claude-sonnet-5-6`.